Whenever the worker process of a genealogy research agent is recycled overnight, investigations that were halfway done misbehave the next morning. Nobody touched the history, but on startup the worker renders its system prompt and opening message afresh from a template.

The agent uses Claude Opus 5.5 on the Claude API. That model has preserved thinking, under which each `thinking` block's `signature` records the `system` prompt, the `tools` and the messages before it. If the re-rendered text differs from what was first sent, it is an edit, and the reasoning after it is lost (`drop_block`) or the request fails (`error`). Four events can trigger this hidden re-render in an ongoing conversation: a restart, a resume, a deploy, and a new template version. The developer traces each one through the code and checks that the originally sent prompt and opening message go out unchanged.